**Q: My understanding is that Accenture sees surviving interruptions as the hard engineering problem for conversational AI. Do I have that right?**

Yes. In Anthropic's 2026 State of AI Agents report, Accenture named resilience as the technical challenge. It contrasted two kinds of behavior. Traditional stateless systems are optimized for scalability, but they lose context when something disrupts them. AI interactions, in Accenture's view, need to tolerate interruptions while maintaining continuity. The interruptions it listed were network glitches, user breaks and system restarts. Accenture compared the desired behavior to human conversation, which naturally resumes after a disruption instead of losing what came before.